**I saw something called Brand Tone Skills - Automations.app while browsing Claude plugins. What is it, and is it just one tool?**

It is a bundle of tools. Brand Tone Skills - Automations.app is a plugin listed in the Claude marketplace on claude.com, and it contains 12 independent AI agent skills. According to its listing, the skills cover brand tone strategy, voice and tone guides, messaging, on-brand copy, terminology, product microcopy, localization and consistency review. Among the skills it includes are brand-voice-audit, brand-voice-guide-builder, brand-voice-agent-handoff, brand-voice-channel-adaptation, brand-voice-consistency-review and brand-voice-localization, each aimed at a different job in brand writing.